# Worked example: recovering a Claude Code cloud session after its VM was reclaimed

Priya left a Claude Code cloud session running in an Anthropic-hosted environment. It had a long build command going, two subagents at work, a `/loop` command scheduled for the session, an MCP task running on a connector, and several edited files that had not been pushed. By the time she returned, the session's VM had been reclaimed.

**Step 1: reopen.** She opens the session from claude.ai/code, which provisions a fresh VM.

**Step 2: take stock.**

| Item | State on the new VM | Her action |
| - | - | - |
| Conversation history | Restored | None |
| Tracking of the MCP task still running on the connector | Restored | None |
| Build command | Stopped, and Claude Code tells Claude so | Ask Claude to rerun it |
| Subagents | Stopped; Claude is told which can be resumed instead of started over | Ask Claude to continue their work |
| Session-scoped scheduled task | Not restored | Rerun the `/loop` command, or ask Claude to schedule it again |
| Unpushed commits and file edits | Not restored | Have the changes redone |

**Step 3: protect the next round.** The edits lived only on the reclaimed VM, so they did not survive. Because this session can push to her repository, she asks Claude to commit and push as it goes.

**Step 4: follow up from the terminal.** Later she sends another instruction without opening the browser:

```bash
claude -p "commit and push what you have so far" --cloud <session-id>
```

The `-p` is required. Without it, Claude Code answers `Attaching to an existing cloud session is not enabled for your account.`